The four caution cleanups for Claude Fable 5.2 agents reduce unnecessary approval requests caused by old instructions:

- Delete memory notes such as "never retry" once they stop being relevant.
- List the routine steps that need no approval, because telling the model to act more freely is too vague.
- Remove or narrow stopping conditions you don't need, such as "stop and review at the first error".
- State exceptions explicitly, since the model treats an instruction containing "never" as absolute.

Risky or irreversible actions should still pass through your own confirmation step.